Under Anthropic's agreement with the General Services Administration (GSA), announced October 27, 2026, government agencies aren't bound by a minimum spend commitment. They can pay for the Claude usage they consume. Anthropic said this lets agencies start without a large upfront commitment. The same agreement set a 40% discount on Claude Enterprise, Claude for Government, and the Claude API.